A real-estate listing writer uses a config template that fills in every sampling knob. Requests to Claude Haiku 4.5 on Claude API version `2023-06-01`, with thinking off, return a 400 error, even after the developer resets the values to their defaults.

The trouble is the pairing. A request carrying both `temperature` and `top_p` is rejected on Claude Opus 4.5, Haiku 4.5, Opus 4.6, Sonnet 4.6, Claude 4.7 and later models, and Claude Mythos Preview. Default values don't exempt it.

Pick one of the two. Where `top_k` is accepted, it can accompany either field. On version `2023-06-01` that means Claude Opus 4.6, Sonnet 4.6, Opus 4.5 and Haiku 4.5 without thinking, so this works for the listing writer:

```json
{"temperature": 0.7, "top_k": 40}
```